`managed-agents-2026-04-01`, the standard beta header for Claude Managed Agents (Anthropic's managed harness for running Claude as an autonomous agent), covered three additions in spring 2026. Memory entered beta under it on April 23, and multiagent orchestration and Outcomes followed on May 6. Dreams, which reorganize a memory store, were the exception: that research preview, also from May 6, 2026, had endpoints gated by `dreaming-2026-04-21`.